An airline's rebooking assistant is twenty messages into a chat when the flight is cancelled. The app must give Claude new operating instructions at once. So far the developer has pasted notes such as "[staff notice]" into the traveler's own message, mixing the company's words with the customer's.

Mid-conversation system messages in the Claude API fit this case: a system message can be appended partway through a conversation. Only some models accept one, so the developer should confirm the assistant's model first. A turn-scoped variant also exists, and it has its own beta header; it is worth examining for a notice tied to one turn of the chat. How to append the message, which models accept it, turn-scoped messages and the effect on the prompt cache are all explained at `https://platform.claude.com/docs/en/build-with-claude/mid-conversation-system-messages.md`.